Every Friday a podcast network lets an agent draft show notes for the week's episodes, and the developer's only protection against a runaway job is a timer that kills it after an hour. A timer tracks minutes, while the real worry is dollars.

Claude Managed Agents, in beta under the header `managed-agents-2026-04-01`, has a direct control for this: the session budget. It is an optional hard spend ceiling, passed in the `budget` field when the session is created. While the agent works, the platform continuously prices everything the session consumes at public list rates. That running total is called the session's list cost. Once list cost reaches the budget, the platform stops issuing new model requests.

The request in flight when the cap is crossed still completes, so the final list cost can land a fraction past the budget. The amount is given in US cents, so `"500"` means $5.